**Q: My cleanup tool treats every failed version lookup in the Claude Enterprise Plugins API as "version doesn't exist." A reviewer says that's too coarse. Why?**

Two statuses are involved, and they mean different things. Version IDs in the Plugins API start with `pluginver_`, and that prefix decides which error you get from a path such as `/v1/organizations/plugins/{plugin_id}/versions/{version}`.

- **`400`:** the `{version}` value lacks the `pluginver_` prefix, so your tool sent something that isn't a version ID. The literal `latest` is the exception, on endpoints that accept it. Getting a single version accepts `latest`, and downloading a version's files does not.
- **`404`:** the value has the prefix but does not identify a version of that plugin.

Only the `404` supports the conclusion that this plugin has no such version. Treat the `400` as a bug in the request.